Release notes for a desktop app are drafted by Claude and returned as JSON with a `body` text field. The request also tells the model to halt at `---`, a leftover from an earlier plain-text template. Whenever a draft uses that divider inside the notes, the JSON breaks off mid-field.

That setting is a stop sequence, and it interacts with structured outputs on the Claude API in a specific way. A stop sequence ends the JSON early only at a place where the schema allows that text, such as inside a string. The `body` value is a string, so `---` is permitted there and cuts the output short. Anywhere else, the text counts as output that doesn't match the schema.

The developer can drop the leftover sequence, and should parse the JSON only when `stop_reason` is `end_turn`.